`CLAUDE_CODE_NEW_RENDERER` controls whether Claude Code v2.1.326 or later uses the rewritten terminal renderer that is rolling out. The value `1` opts in and `0` opts out, which is useful for checking whether the renderer causes a display problem. A second variable, `CLAUDE_CODE_NEW_PAINTER`, works inside the rewritten renderer and requires v2.1.341 or later. It selects the earlier painting code with `0` or the rewritten painting code with `1`.

```bash
export CLAUDE_CODE_NEW_RENDERER="0"
claude
```